"Default access" is the menu option that sets an organization plugin's installation preference on Claude Team and Enterprise plans. To use it:

1. In Organization settings > Plugins & skills, click the "Inventory" tab.
2. Find the plugin and click the menu button at the end of its row.
3. Click "Default access," then select an option under Install.

The new preference takes effect on each member's next session or plugin refresh.